# What a SessionStart hook can return in Claude Code

In Claude Code, a hook is a handler you define that runs automatically at a fixed point in the lifecycle. The `SessionStart` event fires when a session begins or resumes, and its hook can shape that session by returning fields inside a `hookSpecificOutput` JSON object. Five fields belong to this event: `additionalContext`, `initialUserMessage`, `sessionTitle`, `watchPaths`, and `reloadSkills`. They sit alongside the JSON output fields that every hook can use.

**Context.** `additionalContext` holds a string that joins Claude's context when the conversation opens, ahead of the first prompt. JSON is optional when this is all the hook does. Claude Code takes whatever plain text a SessionStart hook writes to stdout and adds it to Claude's context, so printing the text is enough.

**The opening message.** `initialUserMessage` is also a string, but it becomes the first user message. It works in non-interactive mode with the `-p` flag, and in Agent SDK, VS Code extension, and cloud sessions. A prompt you pass yourself is not lost: it runs as the following turn.

**The title.** `sessionTitle` names the session. The hook's input carries a `source` field that says how the session started, and the title applies when that value is `"startup"`, `"resume"`, or `"fork"`. The other two values, `"clear"` and `"compact"`, are not on that list.

**Watched files.** `watchPaths` takes an array of absolute paths. Claude Code watches them for `FileChanged` events for the duration of the session.

**Skills.** `reloadSkills` is a boolean that asks Claude Code to look through the skill and command directories again once the SessionStart hooks are done.